The bucket-holder decision in Enterprise Frontier Safeguards (EFS) settles whether a platform's prompts stay private from its customer. A platform here means a business that sends Claude traffic on behalf of its customers. If the customer holds the bucket, their team can read Transcripts (readable copies of prompts and responses) and Safety Cases, which show part of the platform's prompt text. A platform that needs its prompts kept from that customer should hold the bucket itself.